**Handover note: Ruby and cURL tooling around a hosted agent**

Dana, you are inheriting two pieces of code that talk to Claude Managed Agents (beta): a Ruby client and a set of cURL scripts.

**Why we use this surface.** We once ran a custom agent loop on the Messages API. Managed Agents gives us a server-managed stateful agent instead, with tool execution hosted by Anthropic, a persistent agent config, and a sandbox per session. If we ever deploy to a platform without Managed Agents support, the fallback is the Messages API with tool use.

**Where Claude gets its reference material.** The open-source `claude-api` Agent Skill keeps Claude current on the API, the SDKs, and best practices. Ruby and cURL are both covered, along with Python, TypeScript, C#, Go, Java, and PHP, and all eight apply to either surface. Claude Code bundles the skill. Your other editor supports Agent Skills, so it can install the skill from https://github.com/anthropics/skills.

**One job to do in Claude Code.** The security review is a subcommand of the skill as bundled with Claude Code:

```text
/claude-api managed-agents-secure
```

It checks the agent's settings against "Secure your Managed Agents deployment". Because it is read-only, running it alters no setting.

**Open work on the Ruby client.** The skill documents five client patterns. Our status on each:

| Pattern | Status |
| --- | --- |
| Credential handling | Reviewed |
| File-mount pitfalls | Reviewed |
| Interrupt handling | In progress |
| `processed_at` queued/processed gate | Not started |
| Lossless stream reconnect | Not started |

Ask Claude about the last two first, with the Ruby client open.